**Am I right that Zoom has official webhook samples in more than just Node.js, including one in Go?**

Yes. The Webhooks group of the official Zoom repository list, found in the Zoom plugin of Anthropic's `knowledge-work-plugins` repository, has four entries. The Go one is `Go-Webhooks`, a Go/Fiber webhook listener. The Node.js one is `webhook-sample`, which shows how to receive Zoom webhooks. The other two address specific tasks: `zoom-webhook-verification-headers` demonstrates custom header auth together with webhook validation, and `webhook-to-postgres` stores webhooks in PostgreSQL. Each is hosted under `github.com/zoom`.